**A dedicated course on tool use**

Claude Platform developers who want to concentrate on tool use have a focused option of 9 lessons with one quiz. Tool use is also among the topics of the broader Building with the Claude API course, which has 67 lessons. The shorter course devoted to this single subject is called "Tool use with the Messages API", and it can be found on Claude Academy.